**We standardized on Claude Opus 5.5 across several clouds. Can you map out where the fast option works for it?**

Claude Opus 5.5 has fast mode, the higher output speed setting, available on three platforms. On the Claude API and on Claude Models on Google Cloud (Anthropic managed), it works through both the Messages API and Managed Agents. On Microsoft Foundry (hosted on Azure), it works through the Messages API only, and you send requests to a deployment of the fast mode model, whose ID ends in `-fast`, without `speed`.

Two platforms are missing from the map. Claude Opus 5.5 is not listed for fast mode on Claude Models on Google Cloud (Google managed) or on Microsoft Foundry (hosted on Anthropic), even though both of those offer fast mode for other models.